**Making a tool callable from Claude's code**

Before code running in Claude's code execution environment can call one of your tools, that tool has to be opted in. The first question is whether it is safe to run programmatically or repeatedly, since only such tools should be exposed this way. Opting in happens tool by tool, in the tool definition sent to the Claude API, by adding the `allowed_callers` field. Doing so turns on Programmatic Tool Calling (PTC), which runs through the beta messages API. A Python loop from the Claude Cookbook (November 24, 2025) opts in a whole list of tool definitions named `ptc_tools`:

```python
for tool in ptc_tools:
    tool["allowed_callers"] = ["code_execution_20250825"]
```